A teacher who requests a differentiated social studies lesson without stating tier scope should get a single question back, not several: "I'll differentiate this into below / at / above grade-level tiers — are those the right three? And any specific learner needs I should know about (ELL students, IEP accommodations, reading levels)? If not, I'll apply UDL defaults (sentence stems and vocabulary support across all tiers)." A teacher who has already given the scope skips that step, with defaults applied silently. Rule R8 of Anthropic's `k12-lesson-differentiation` skill lays out both paths for Claude.